**Q: I'm new to this. What does an MCP server actually give Claude Code? Is it just a list of functions?**

It can be more than functions. The Model Context Protocol (MCP) is what lets Claude Code connect to external services, and an MCP server is the piece that sits between Claude Code and such a service. A server can provide three kinds of things: tools, prompts, and resources. All three extend what Claude can do inside Claude Code. Picture Claude Code's MCP client connected to two servers at once: each one offers its own tools, prompts and resources, and each one calls its own outside service.